Schools order their science topics differently, and a guess about unit position drawn from the standards' canonical order is correct only where that order is followed. A lesson plan therefore locates a lesson within a unit only after the teacher has stated the position. Without that information, the lesson stands alone and links by concept, as in "builds on what students know about living things; pairs naturally with cells whenever you teach them". Anthropic's `k12-lesson-plan-creation` skill applies this rule in the 2–3 sentences headed "Unit storyline context".